**Q: Checking my understanding of raw video in the Zoom Video SDK on Windows: my delegate gets one callback for frames and a separate one telling me whether video is on. Correct?**

That's correct. In the example from the Zoom plugin for Claude, in Anthropic's knowledge-work-plugins repository, a class derived from `IZoomVideoSDKRawDataPipeDelegate` (the listener you subscribe to the Raw Data Pipe) overrides two methods. `onRawDataFrameReceived(YUVRawDataI420* data)` delivers each frame. `onRawDataStatusChanged(RawDataStatus status)` reports status, and the value `RawData_On` means video has started. The example treats any other status as video stopped.

```cpp
class VideoRenderer : public IZoomVideoSDKRawDataPipeDelegate {
public:
    void onRawDataFrameReceived(YUVRawDataI420* data) override {
        if (!data) return;
        // handle the frame
    }

    void onRawDataStatusChanged(RawDataStatus status) override {
        if (status == RawData_On) {
            std::cout << "Video started" << std::endl;
        } else {
            std::cout << "Video stopped" << std::endl;
        }
    }
};
```